**I keep hearing that companies go "AI-native" in engineering. Why did Deepgram feel it had to?**

Two pressures come up in Anthropic's case study on Deepgram, the speech-model startup. The first was scope. Deepgram's engineers cover inference, APIs, SDKs, billing, integrations, infrastructure and apps, and traditional workflows couldn't get across all of that fast enough.

The second was competition. Kris Efland, Deepgram's VP of Engineering, put it this way: "Our competitors and startups we haven't even heard of yet are building AI-native now, and the cost of code generation is approaching zero." He added, "If we don't ship it, someone else does, and customers follow whoever ships." Deepgram responded by rebuilding its engineering on Claude.